Saved the file, retried the request, same result. A developer for a laundromat chain added a machine-status server to the proxy configuration, and the proxy keeps logging `no route for host`.

MCP tunnels on Claude Platform (research preview) produce that message for one of two reasons. Either `config.yaml` was edited without restarting the proxy, or `tunnel_domain` doesn't match the domain assigned to the tunnel.

Handle both together. Open the tunnel detail page, copy the exact domain shown there into `tunnel_domain`, and then restart the proxy:

```bash
docker compose restart mcp-proxy
```

On Helm, apply an edit to `routes` with `helm upgrade`. The restart is needed after any edit to `config.yaml` or its `routes`, including adding an `auth` route for an authorization server.